**First self-hosted run done. Which folder holds the agent's final output? A colleague said to check `/mnt/session/outputs`.**

Your colleague is thinking of Anthropic's cloud sandboxes. There, the session's system prompt tells the agent to copy final deliverables into `/mnt/session/outputs`. Self-hosted sandboxes for Claude Managed Agents (beta) have no such directory, and their system prompt omits that instruction.

Look under the worker's working directory instead, which is typically where the files end up. Deliverables stay at whatever path the agent wrote them to, and the worker does not upload them, so collecting them from your sandbox is your job. For a predictable location on later runs, put the full path of a directory that the worker's file tools can write to in your agent's system prompt.